**Answering tool calls that come from code**

When a model-written script in a code execution container needs your tool, the call still goes out to your code and back, and it looks the same as a call Claude makes directly. One handler can serve both cases on the Claude API, with one rule for scripted calls: the user message you send back contains only the results. In programmatic tool calling, requests arrive as `tool_use` blocks and replies go out as `tool_result` blocks. Here, in Python, `b` is one such block and `list_paid_claims` runs the tool.

```python
result = {"type": "tool_result", "tool_use_id": b.id, "content": list_paid_claims(**b.input)}
history.append({"role": "user", "content": [result]})
```